Blank bubbles appeared in the chat window of a gardening advice app, so the developer of the relay server added a rule that discards any content block with no text. The blanks were thinking blocks from Claude Haiku 5.5, a model with preserved thinking, and the relay is the wrong place to remove them.

A thinking block with empty text is complete. Its `signature` holds the reasoning in encrypted form. The app has to send each response's whole `content` array back to the Claude API, in order, and that includes these blocks. It cannot return what the relay never delivered.

Middleware that relays Claude API responses should therefore hand empty-text thinking blocks to the caller, along with the `input_transformations` array. The developer deletes the rule from the relay and has the chat window skip those blocks when drawing, while the stored history keeps them.